Two references guide a team's port of a scientific toolkit: general translation rules and a table of case-by-case answers. The architect suspects they may disagree somewhere. Anthropic's Claude Code Migration Kit checks this with a joint audit, run once every site has a row in the gap inventory (the case-by-case table). Adversarial agents read the inventory and the rulebook together and hunt for contradictions, such as a row the rules would translate wrong or a rule no row exercises. Each conflict must name the rule, the row and the concrete translation that goes wrong: "no contradiction without an example." Claude writes each conflict into the file with a proposed fix and applies confirmed fixes on the inventory side. Rulebook changes are only queued for the human, not applied.